Diego writes onboarding notes for engineers joining a team that builds Model Context Protocol (MCP) servers. His draft says that one proposal settled everything about the newest JSON Schema version in MCP, and a reviewer has flagged the sentence as too broad.

Two proposals are involved. SEP-1613, created on 2025-10-06, establishes only the foundation: JSON Schema 2020-12 is the default dialect for schemas embedded in MCP messages, such as tool `inputSchema` and `outputSchema` and elicitation `requestedSchema`, whenever no `$schema` field is present. Comprehensive support for 2020-12 features is addressed by a separate proposal, SEP-834 (Full JSON Schema 2020-12 Support).

Diego can fix his notes by citing SEP-1613 for the default version and SEP-834 for full feature support, and by sending readers to the current MCP specification for authoritative requirements.